**Q: Need a curl one-liner to list Code Artifacts via the Claude Compliance API. Anyone?**

Put your Compliance API key in the `ANTHROPIC_COMPLIANCE_API_KEY` environment variable and run this:

```bash
curl https://api.anthropic.com/v1/compliance/apps/code/artifacts -H 'anthropic-version: 2026-10-21' -H "Authorization: Bearer $ANTHROPIC_COMPLIANCE_API_KEY"
```

The command calls the List Code Artifacts endpoint, `GET /v1/compliance/apps/code/artifacts`, with two headers: one for the API version and one for authentication. Keep the double quotes around the `Authorization` header so that your shell expands the variable. With no `limit` set, you get at most 20 Artifacts, sorted by Artifact identifier. That is only the first page, so keep requesting pages until `next_page` is absent from the response.